# Troubleshooting Claude Cowork: Claude can't reach or change my material

**Symptom: a task started on my phone can't see files on my laptop.**
Cowork runs in the Claude desktop app, on the web and in the Claude mobile app, but the desktop app is the one where Claude works directly with files on your computer. A task begun on the web or a phone reaches your connectors (the links to apps such as email and cloud storage) and does not reach local folders. Start the task from the desktop app instead.

**Symptom: Claude finds a cloud document but can't act on it.**
Cloud connectors differ in what they allow. Some are read-and-search only. Google Drive can create, share, move and trash files. M365 can create and update files, provided its write tools are on for your account. To confirm what a given connector can do, read its description when you enable it.

**Symptom: I want Claude to revise a document repeatedly, and the connector doesn't behave like a folder.**
Cloud-based files behave differently from files in the working folder, which is the folder on your computer that you add to a task. Claude edits files directly in the working folder, so documents get built and revised there.

**Symptom: the tool I need has no connector.**
For internal dashboards, vendor portals and web apps behind a login, use Claude in Chrome. This browser extension lets Claude read pages and interact with them directly. It may not be available on some enterprise plans.